Getting a secret into an agent's sandbox safely is a common requirement when the agent calls an outside service. If the CLI, SDK, or service reads its authentication from an environment variable, Claude Managed Agents has had a matching option since June 9, 2026. On that date, vaults added a way to securely inject such secrets into the sandbox, called environment variable credentials.